Before-and-after usage numbers show a developer what a change to Claude API prompt caching did, for example a change that moves dynamic content from above a cache breakpoint. For the developer to obtain those numbers independently, the change should arrive together with a runnable script that sends the same request twice and prints the usage meters. That script is the cache probe. Its runs are billed in real tokens each time, and they may execute the project's tools.